`ApiKey` on the Anthropic C# SDK's `AnthropicClient` expects a Developer API key, while its sibling `AuthToken` expects an access token, for instance one issued by Workload Identity Federation. Both exist for passing a Claude API credential yourself:

```csharp
using Anthropic;

AnthropicClient client = new() { ApiKey = "my-anthropic-api-key" };
```

If more than one credential source is available, the SDK's credential precedence settles which one is used.